Filtering content is one job a developer can give Claude, and moderating content in general is another. Someone planning either one may want established techniques and best practices before building. Among the five production guides that Anthropic offers for common Claude use cases, the one that supplies them for this work is the content moderation guide.